Lena runs a small event-planning business and has built up several workspaces in Claude, one for each wedding and conference. She has started using Claude Duet and wants it involved in her current events without opening up every old one.

Claude Duet can work with a user's Claude projects, and the user chooses which projects it sees. Lena can therefore select this season's events and leave the rest out.

One limit matters for her: Claude Duet can't message classic projects. Classic projects are the kind that exist alongside the new version of projects, a beta offered on Team and Enterprise plans where an owner has turned it on. If Lena's projects are classic, she cannot count on Duet sending messages to them, though she can still start chats with Claude inside each one herself.